**The `.claude-plugin/` directory**

`.claude-plugin/` is the directory of a Claude Code plugin where the manifest, `plugin.json`, must be placed. Anthropic's `plugin-structure` skill lists this as a critical rule and pairs it with a second one: the component directories for commands, agents, skills and hooks must be at the plugin root level. They must not be nested inside `.claude-plugin/`. The component folders therefore sit beside the manifest directory, as these paths show:

```
plugin-name/.claude-plugin/plugin.json
plugin-name/commands/
plugin-name/agents/
plugin-name/skills/
plugin-name/hooks/
```